If `lookup_order` is first in the `tools` array on one Claude API request and last on the next, earlier reasoning stays valid on Claude Haiku 5.5 and the other models with preserved thinking (the check of replayed `thinking` blocks against their conversation). A tool field sitting at its default value is likewise no difference. A tool list that grows when a plugin connects is another matter and can break the conversation. Order is harmless because the check compares tools as a name-keyed set.